**Q: What last-minute checks on labels, dates and errors happen before Claude hands over a comps file?**

The comps-analysis skill in Anthropic's financial-services repository has Claude work through an output checklist before delivering a comparable company analysis. Four of its items deal with these points. Units must be clearly labeled as millions or billions. The date stamp must be current and take the form "As of [Date]". Sanity checks must pass, which the skill describes as margins being logical and multiples being reasonable. Finally, formula auditing must show no errors, and the checklist names three spreadsheet error values: `#DIV/0!`, `#REF!` and `#N/A`. Other items on the same checklist cover comparability, cell comments, hyperlinks and statistics.